**Three Optiver leaders on Claude, with context**

Anthropic's case study on the trading firm Optiver quotes several of its technology leaders. Three of their remarks concern different parts of the firm's work.

Lance Braunstein, the CTO, spoke about what set Claude apart, which was consistency over long tasks. "Plenty of models can do any individual step in this pipeline," he said. "Far fewer will do fifteen steps in sequence and still be right at the end, and that's what long-horizon engineering work demands." A related preference at Optiver is for output that marks its own uncertainty over output that offers a plausible guess. The reason is that an error surviving review in exchange connectivity, the software joining Optiver to exchanges, ends up in the market.

David Gross, Head of Options Technology, commented on a language migration. A large options trading system had been written in C while nearly all other Optiver software was in C++. The firm rewrote it so that teams could share code in place of keeping separate versions, and so that new engineers would find the same familiar language throughout. "Claude Code made this migration possible," Gross said. He added that Optiver would never have begun so massive a project without it, and that it remains by far the largest codebase transformation the firm has undertaken.

Michael Lepa, Head of Technology Ecosystem and Innovation, addressed adoption outside engineering. All Optiver employees now have access to Claude, and AI champions assist their colleagues in finding uses and building skills. In Lepa's words, "It allowed people to adopt the same tooling that developers were using."